**Do I call my STS function once and pass the token string to the Anthropic Python client?**

*I'm wiring up Workload Identity Federation on AWS and planned to fetch the token at startup.*

Pass the function itself, without parentheses, so the SDK can call STS again on each refresh. It goes into `WorkloadIdentityCredentials` along with IDs read from the environment:

```python
import os

import anthropic
import boto3
from anthropic import WorkloadIdentityCredentials


def get_sts_web_identity_token() -> str:
    sts = boto3.client("sts", region_name="us-east-1")
    resp = sts.get_web_identity_token(
        Audience=["https://api.anthropic.com"],
        SigningAlgorithm="RS256",
        DurationSeconds=300,
    )
    return resp["WebIdentityToken"]


client = anthropic.Anthropic(
    credentials=WorkloadIdentityCredentials(
        identity_token_provider=get_sts_web_identity_token,
        federation_rule_id=os.environ["ANTHROPIC_FEDERATION_RULE_ID"],
        organization_id=os.environ["ANTHROPIC_ORGANIZATION_ID"],
        service_account_id=os.environ["ANTHROPIC_SERVICE_ACCOUNT_ID"],
        workspace_id=os.environ.get("ANTHROPIC_WORKSPACE_ID"),
    ),
)

message = client.messages.create(
    model="claude-opus-5-6",
    max_tokens=1024,
    messages=[{"role": "user", "content": "Hello from AWS"}],
)
```

The federation rule, organization and service account IDs are read with `os.environ[...]`, while the workspace ID uses `os.environ.get(...)`. Once built, the client sends Claude API requests with `client.messages.create(...)`.